"5 well-researched targets beat 20 generic ones" is how one Anthropic skill puts its preference for quality over quantity in private equity prospecting. The shortlist it asks Claude to produce has seven fields per company: name, description, estimated revenue or size, location, founder/CEO name, website, and the reason the company fits the thesis. That shortlist is the output of the discovery step in deal-sourcing, a skill in the anthropics/financial-services repository.